`subject_types_supported` contains two entries, `public` and `pairwise`, in the discovery document for signing in with Claude (beta). The presence of `public` does not describe what an app gets. The `sub` that an app receives is pairwise in every case, so code that handles the value should treat it as a pairwise subject identifier.